Six months ago, the maintainer of a municipal transit alert writer picked a setting for how much Claude spends per reply and never revisited it. Now a newer Claude model is replacing the old one, and the delay-notice route also needs to respond faster. Both events are occasions for an effort sweep, which sends the same prompt at each effort level and compares tokens and time. Effort controls how many tokens Claude spends on a response, and every model is calibrated differently, so a level chosen on the old model may not behave the same way on the new one. Anthropic names two moments for a sweep: adopting a model and tuning a route. The maintainer should run real alert requests against the new model, run the delay-notice requests as their own sweep, drop any level the model lacks, and read the answers too.